**A skill missing from `system/init` may still be loaded (Claude Agent SDK)**

A skill can be absent from both lists in the Claude Agent SDK's `system/init` message and still be available to Claude. Among skills, the `skills` array and the `slash_commands` field report only the user-invocable ones. When you look for a skill in either list and don't find it, check the frontmatter of its `SKILL.md` before assuming that loading failed. The setting `user-invocable: false` produces this result: the skill loads for Claude and stays off both lists.